Priya leads a support team and shares an open-tickets dashboard built in Claude Code. Her colleague Tom opens the same link and sees fewer rows than she does.

This is expected. The dashboard is an artifact, a live page Claude Code publishes on claude.ai, and it calls an MCP connector when someone views it. By default, each call uses the account of the person viewing the page, not the publisher's. Tom sees what his account can access.

Live sharing is the exception. If Priya turns on live sharing for a dashboard, the calls she shares run through her account, so she should check what data the dashboard shows before she shares it.

Connector calls from artifacts are available on Pro, Max, Ultra, Team, and Enterprise plans and require Claude Code v2.1.209 or later.